Freshly issued key in hand, a developer at a drone surveying company wants a terminal one-liner to confirm that it can see the staff's cloud conversations with Claude from June 1, 2026 onward.

The Compliance API remote session list does this for Claude Enterprise organizations. The key must be a Compliance Access Key with the `read:compliance_user_data` scope; an Admin API key (`sk-ant-admin01-...`) gets 403 Forbidden.

```bash
curl --fail-with-body -sS -G \
  "https://api.anthropic.com/v1/compliance/apps/sessions/remote" \
  -H "x-api-key: $ANTHROPIC_COMPLIANCE_ACCESS_KEY" \
  -H "anthropic-version: 2026-10-21" \
  --data-urlencode "created_at.gte=2026-06-01T00:00:00Z" \
  --data-urlencode "limit=100"
```

`created_at.gte` keeps sessions created on or after that timestamp, and `limit` asks for up to 100 of them. The response is a JSON object. Its `data` array holds the session metadata, with IDs such as `cse_01WpQrStUvXyZaBcDeFgHjK6`, and its `next_page` token fetches the following page when it is not `null`.